`application_type` is a parameter defined in OpenID Connect Dynamic Client Registration 1.0 that affects Model Context Protocol (MCP) clients during registration. When an authorization server supports both OpenID Connect (OIDC) and Dynamic Client Registration, it may enforce additional constraints on the client's redirect URIs based on this parameter. In MCP, Dynamic Client Registration is the way clients obtain OAuth client IDs without user interaction, and it is deprecated as of protocol version `2026-07-28`.